**Q: New to this. What do I need to tell Claude.ai to get a usable sales report?**

Connect your CRM first, then give Claude five things: the timeframe, the metrics, the segments to analyze, who will read the report, and any particular questions it must answer. A request that covers all five might read:

> I need a Q4 sales report for our exec team meeting next week. Pull October through December from HubSpot. Show revenue versus Q3, and whether growth came from more deals or bigger deals. For Enterprise, Mid-Market and SMB, give revenue, number of deals and win rate. Tell me what's working and what needs to change.

Here the exec team is the audience, and "more deals or bigger deals" is one of the questions that the analysis has to settle.